`tunnel.tokenVersion` in `values.yaml` acts as the restart trigger for a Claude Enterprise MCP tunnel on Helm when a secrets tool writes the connect token. The existing Kubernetes Secret is kept. Have the tool write the new token, and confirm that the Secret holds it. Then give `tunnel.tokenVersion` any new value and apply the change, which restarts the pods. The rollout is done when no old pod is left and each new pod is Ready. Never write the leaked token back.